Nikolai, a solo product manager at a design tool company, has read his main rival's website closely. He still does not know where the rival is heading or what its users really think.

Two kinds of evidence get special mention in the competitive-brief skill of Anthropic's product-management plugin (repository anthropics/knowledge-work-plugins). The skill calls job postings underrated competitive intelligence, and its example is that a competitor hiring ML (machine learning) engineers signals a strategic direction. It calls customer reviews "gold" because they reveal what real users love and hate, unfiltered by marketing.

Both appear in the skill's web search research step, which lists job postings along with customer reviews and ratings on G2, Capterra and TrustRadius. Nikolai would read the rival's open roles for direction and its reviews for praise and complaints.